**Q: We took away a Claude Code agent's access to an extra Slack channel. What does that show up as in the activity feed?**

It appears as `ccr_agent_slack_access_scope_deleted` in the Claude Compliance API. That activity records that a Claude Code agent's access to an additional Slack channel, one beyond the channel it is assigned to, was revoked. You can filter for it:

```
GET /v1/compliance/activities?activity_types[]=ccr_agent_slack_access_scope_deleted
```

Three fields identify what was revoked: `agent_id` is the agent that lost access (for example `"cagt_01HX..."`), `slack_channel_id` is the channel (for example `"C01ABC..."`), and `slack_team_id` is the Slack workspace. If `slack_channel_id` is empty, the revoked grant covered the entire workspace. Removing the agent's dedicated assignment is a different activity, `ccr_agent_slack_binding_deleted`.